HIPAA-eligible offerings from Anthropic are available to customers who execute a Business Associate Agreement. Their availability is one of the company's published data-handling commitments, which appear together with its certifications and sub-processors. According to Anthropic's Enterprise AI Transformation Guide for Life Sciences, the place to find all of this is the Trust Center.